The Zoom MCP remote server works over Streamable HTTP/SSE, according to the `zoom-general` skill in the partner-built Zoom plugin (`anthropics/knowledge-work-plugins`). The skill attaches a condition to this path: it should be used when the target client or agent supports MCP transports. Claude and VS Code are the two examples it gives of such clients. The note appears among the guardrails for choosing between Zoom's REST API and MCP.